# Timeline: what keeps running after a Claude Enterprise user is blocked by IP

Claude Enterprise offers a beta IP allowlist that confines an organization's covered apps to specific IP ranges. Losing access and stopping work already set in motion are separate events, and they follow different clocks.

**Once blocked.** A user outside the list loses access to the organization in Claude in a browser, the desktop and mobile apps, Claude Code (when signed in with a Claude account), Claude in Chrome, the Office add-ins, Cowork, and Remote Tools. Connectors and artifacts in those apps are included, except artifacts that a user shared outside the organization. Claude Design, Claude in Slack, and Claude Academy aren't covered.

**For up to 24 hours.** A task that Claude was working on in a chat at the moment of the block can carry on. From outside the list, the user can neither open nor control that chat.

**With no time limit.** The user's cloud scheduled tasks go on starting runs, on schedule or on GitHub events. This holds for scheduled tasks in Cowork, scheduled tasks in the unified Claude experience, and Claude Code cloud scheduled tasks. The user can't open or change them in the Claude apps from an unlisted address.

**Ending new runs takes a separate action.**

| Scope | Action |
|---|---|
| One user | Remove them from the organization, or take away any custom roles that give them the scheduled tasks permission |
| Every member | An owner turns off **Scheduled tasks** in claude.ai: **Organization settings**, **Capabilities** settings page, **Remote sessions** section |

Scheduled tasks that belong to Claude in Slack can keep running.